**One of my subagents is much hungrier than the rest. On Claude Managed Agents, will it burn only its own share of the budget?**

It has no share of its own. A multiagent session has a single session budget that all threads draw on, and per-thread caps don't exist. A heavy thread can use up list cost that you meant for the others.

Each thread's consumption is priced at its own served model's list price, so threads on different models add to the total at different rates. Pausing is also per thread: the cap is checked before each model request, and threads pause independently rather than all at one moment. Size the budget for the combined work of the whole session.